**Worked example: a US-style offer letter for a UK hire**

Suppose employment counsel runs the hiring-review skill from Anthropic's employment-legal plugin on an offer for someone who will work in the UK. The letter was adapted from a US form, contains no at-will clause, and does not mention holidays or pension.

The missing at-will clause is not a defect. At-will employment, where either party can terminate without cause or notice, does not exist in the UK according to the skill, which tells Claude to check for such language only when the jurisdiction is the US. Claude is also told never to suggest adding it to a non-US letter, since it has no legal meaning there, may clash with mandatory statutory terms, and shows the employee's lawyer that the employer misunderstood the jurisdiction.

What Claude checks instead is the notice period against the statutory minimum, the probation terms, any mandatory local clauses, and the written-statement particulars. The skill says a UK letter must contain the particulars under ERA 1996 s.1: pay, hours, notice period, holidays, pension, and disciplinary/grievance procedures. The letter's silence on holidays and pension is therefore an issue to report. The skill adds that UK employees have statutory protections from day 1, with unfair dismissal protection after 2 years of service and automatic unfair dismissal for protected reasons from day 1.

The findings go into the skill's output template, which includes these lines:

```markdown
## Hiring Review: [Candidate] — [Role] — [Jurisdiction]

**Overall:** [Clear to send | Changes needed | Escalate]
```

Sections on jurisdiction, classification, restrictive covenants, jurisdiction-specific requirements, the offer letter and action items follow. A note warns that the review applies the rules of the work jurisdiction and may not apply as written if the location changes or the role spans jurisdictions.